**I treat a `success` result from `/compact` as proof that compaction happened. If there were nothing to compact, the Claude Agent SDK would return an error, right?**

No, and that assumption will mislead your code. When a continued session has messages but nothing that `/compact` can summarize, the run still finishes with a `success` result. No error is returned, and no `compact_boundary` system message arrives.

The explanation is in the result text. For example, a session that holds a prompt but no reply from Claude yet returns `Not enough messages to compact.`

To confirm compaction, check for the system message with subtype `compact_boundary`, which the SDK yields only when compaction ran. When that message is missing, read the text of the `success` result to learn why the history was left as it was.